**My agent definitely fetched web pages, but `web_fetch_requests` is 0. Bug?**

That is expected. In a Claude Managed Agents (beta) session, `usage.server_tool_use` counts server-executed tool requests for pricing purposes:

```json
"server_tool_use": {
  "web_search_requests": 3,
  "web_fetch_requests": 0
}
```

Web fetch has no per-request charge and isn't metered, so its counter reads `0` even when the agent fetched pages. Web search is different: each request is priced into the session's list cost, and `web_search_requests` records how many there were. To see how often a tool was called, check the Tools tab in the Claude Console's session viewer.